**I'm new to deploying connectors. I pushed a server through `managedMcpServers`, but it doesn't appear for users and Claude Desktop reports a configuration error. Where do I start?**

Check that the entry has a `transport` field. In Claude Desktop on 3P, a managed MCP server is a remote (HTTP or SSE) or local (stdio) connector that you deploy to users' devices, and every entry in `managedMcpServers` needs `transport`, except for a built-in server. A remote HTTP entry looks like this:

```json
[
  {
    "name": "internal-search",
    "transport": "http",
    "url": "https://mcp.example.corp",
    "oauth": true
  }
]
```

If your entry has `type` where this one has `transport`, that is the cause: Claude Desktop doesn't read `type`, the field name used in a plugin's `.mcp.json` file.